On Monday an analyst at a sports-data company could use a feature in Claude Enterprise, and by Thursday she could not. The developer of the company's support tool wants it to show what her role allows today and what changed during the week.

Those answers come from different parts of the Compliance API. List Compliance Role Permissions returns the permissions currently granted to a role, which settles the first half. It describes the present state.

The timeline comes from the Activity Feed, queried for its role-based access control (RBAC) activity types. Examples are `rbac_role_assigned` and `rbac_role_permission_added`. These types record historical role assignments and permission changes.

The tool can therefore use two panels: "Allowed now", filled from List Compliance Role Permissions, and "History", filled from Activity Feed results filtered to the RBAC activity types.